# Reply drafting in Claude for Outlook

Claude for Outlook writes replies, reply-alls, and forwards directly into Outlook's native compose pane and leaves them unsent. The user states what the message should say, as in "Forward this to Dana with a two-line summary". Claude makes a deliberate choice between reply and reply-all, and it gives a warning before adding a recipient who was not on the thread. Sending is always the user's click, since the add-in does not request the `Mail.Send` permission. It is generally available on Pro, Max, Team, and Enterprise plans and through third-party platforms, not on Free.